Curriculum developer Anneke prints each message as her agent drafts a semester outline, then copies the useful parts from the terminal by hand. She wants the pieces gathered automatically while they stream.

The `capture_message_content` helper from the Claude Cookbook chief of staff notebook (September 2025) does this for plan mode in the Claude Agent SDK for Python, where the agent plans without acting. Called once per streamed message, it collects from three places: text blocks in `msg.content` (via `block.text`), the parameters of Write tool calls, and the final `msg.result` attribute when it is non-empty. Text and results share one list, while Write content and paths get their own.

```python
def capture_message_content(msg, plan_content, write_tool_content, write_tool_paths):
    if hasattr(msg, "content"):
        for block in msg.content:
            if hasattr(block, "text"):
                plan_content.append(block.text)
            if hasattr(block, "type") and block.type == "tool_use":
                if hasattr(block, "name") and block.name == "Write":
                    if hasattr(block, "input") and isinstance(block.input, dict):
                        if "content" in block.input:
                            write_tool_content.append(block.input["content"])
                        if "file_path" in block.input:
                            write_tool_paths.append(block.input["file_path"])
    if hasattr(msg, "result") and msg.result:
        plan_content.append(msg.result)
```